**Why Claude Code 2.1.345 may still need developers' own cloud credentials**

Updating to Claude Code 2.1.345 or later doesn't always remove the need for a developer's own Google Cloud or Azure credentials. In some organizations, Claude Code won't perform the in-app sign-in until an admin allows browser sign-in, an optional step that needs a redirect URI ending in `/gateway-sign-in/callback`. This is the case when the Enterprise Admin Console has **Workforce Identity sign-in flow** or **Entra ID sign-in flow** set to `broker`, because browser sign-in has to be allowed in place of the broker.